**`mcp_client.py` and its two components**

`mcp_client.py` holds the MCP client in the Python project of the Claude Academy course "Claude with Amazon Bedrock". Two components work together inside it. The MCP Client is a custom class that the developer writes to make the session easier to use. The Client Session is the actual connection to the MCP server, and it is part of the MCP Python SDK rather than code written for the project.